Wedding planners use a seating-chart helper in very different rhythms: some fire off edits, others phone a guest between every message. Its developer wants one storage setting for the guest list that holds up in both cases on Claude Fable 5.1.

The choice concerns the prompt cache, which stores a prompt's repeated opening. Anthropic priced three settings on a 20-issue triage job on August 26, 2026, with pauses of 6 minutes. The keep-alive setting refreshed the 5-minute cache with a `max_tokens: 0` request on the unchanged prefix every 4 minutes.

| Turns paused | 5-minute | 1-hour | Keep-alive |
| --- | --- | --- | --- |
| None | $2.42 | $3.09 | $2.29 |
| 10% | $4.50 | $2.96 | $2.36 |
| Every turn | $22.89 | $3.01 | $2.62 |

Figures are USD per session. Keep-alive was cheapest in all three rows, which suits this helper. In sessions with 45-minute pauses, the 1-hour cache cost less than keep-alive.